A game-development marketplace sells metered Claude API access to indie studios. All calls currently leave under the marketplace's organization with nothing marking which studio sent them, so none is attributed to any customer.

User profiles fix that in two steps: register the studio once, then pass the profile's ID with each request. In the Python SDK:

```python
profile = client.user_profiles.create(
    name="Example Corp",
    access_type="passthrough",
    external_user_details={"reference_id": "cust-123"},
)
message = client.messages.create(
    model="claude-opus-5-6",
    max_tokens=16000,
    messages=[{"role": "user", "content": "Hello"}],
    user_profile_id=profile.id,
)
```

The studios buy API access, so `access_type` is `"passthrough"`. The `user_profile_id` argument attributes this `claude-opus-5-6` request to the studio, which lets a safety enforcement action apply to it instead of the whole organization. In production the creation step runs once per studio, since it isn't idempotent, and later requests read the saved ID from the studio's record.